An engineer maintaining a webinar host's branding app suspects the first drawing call is running before things are ready. He wants it to try again a few times, pausing longer each time, and then give up with an error.

The Zoom plugin in Anthropic's knowledge-work-plugins repository offers this pattern for Zoom Apps SDK camera mode, which overlays graphics on the user's camera feed. Camera mode runs on CEF (Chromium Embedded Framework), which needs time to initialize, and the plugin's guide answers that race with retries and exponential backoff:

```javascript
async function drawWithRetry(drawFn, maxRetries = 5) {
  for (let i = 0; i < maxRetries; i++) {
    try {
      await drawFn();
      return; // Success
    } catch (error) {
      if (i === maxRetries - 1) throw error;
      await new Promise(r => setTimeout(r, 200 * Math.pow(2, i)));
    }
  }
}
```

A failed attempt is followed by a wait of `200 * Math.pow(2, i)` milliseconds: 200 ms, 400 ms, 800 ms and so on. When the last attempt fails, the helper rethrows the error.